For Claude Managed Agents (beta), the Claude API restrictions in limited sandboxes judge each call from a cloud sandbox with `limited` networking on two factors. The first is what the call does. The second is which Claude organization owns its API key: either the session's organization, meaning the one that runs the session together with all of its workspaces, or another organization. Some actions fail with a key from any organization, while others fail when another organization owns the key.